**Bug? I sent no query parameters to the Compliance API `user_preferences` endpoint, so I expected only filled-in values, but I got a `null`.**

That is expected. The default list from this beta, Claude Enterprise-only endpoint includes a member once at least one of the two values is set, provided the instructions aren't withheld. The other value can be `null`:

```json
{
  "user": {
    "id": "user_01WxYzAbCdEfGhJkMnPqRsTu",
    "email_address": "priya@example.com"
  },
  "conversation_preferences": "Keep answers brief and cite sources.",
  "cowork_global_instructions": null
}
```

This member wrote **Instructions for Claude** in claude.ai (`conversation_preferences`) and has no Cowork **Global instructions** (`cowork_global_instructions`). Treat both fields as nullable. A bare request also returns only the first page, so follow `next_page` for the rest.